**Q: Our plant counts some parts individually and others by the box. For the claude-for-manufacturing pulse trend, can I add them into one output total?**

No. The plugin's pulse day record stores `planned_qty` and `actual_qty` as objects that map a unit to a number, and its contract says they are never summed across units. The sample data carries two units, `each` and `box12`:

```yaml
planned_qty: { each: 1530, box12: 520 }
actual_qty: { each: 1502, box12: 509 }
```

When either field carries two units, the reader of the record plots two series, or one per unit. Here that means a series for `each` and a separate series for `box12`. The `morning-plant-pulse` skill writes these records, one per site per production day.